At a family dinner, a carpenter hears two aunts disagree about what his grandfather did during the Nazi years. One says he was in the party, and the other denies it. He would like to check the records, and he is unsure what a membership entry would even mean.

The "NSDAP Archiv - DER SPIEGEL" plugin, listed in the Claude marketplace on claude.com, addresses people in his position. Its listing says that DER SPIEGEL has made the Nazi Party (NSDAP) membership records searchable, and it asks: "Was your grandfather a member of the Nazi Party, the SS, or the Waffen-SS?" Two further questions follow in the listing: what such a membership tells you, and how you can dig deeper into your family's history.

The carpenter can start by selecting "Add to Claude" on the plugin's listing, which describes its purpose as "Search for NSDAP party members".